A consultancy builds the same lawn-care scheduling assistant for clients on four stacks. Its engineers keep a separate variable for the output token limit in every version because nobody remembers how to reach the live settings.

That shadow variable is unnecessary. The tool runner, the beta helper in the Claude SDKs that drives the tool-calling loop, gives access to its request parameters, though the route differs by language:

- Go has a public field, `runner.Params`.
- Java has a method, `runner.params()`.
- PHP has a getter, `$runner->getParams()`.
- Ruby changes values in place with `runner.params.update(...)`.

```ruby
runner.params.update(max_tokens: 2048)
```

Writing has side effects in some of them. In Java, `setNextParams()` inside the loop skips the runner's automatic append of that turn, and PHP's `setMessagesParams()` does the same. Go appends the assistant message and tool results regardless of edits to `Params`.